A machine-readable inventory of a PDF's fillable fields is what Claude needs first in the research-agent pdf skill's fillable-form workflow (anthropics/claude-agent-sdk-demos). The inventory is a JSON list whose basic entries identify each field by a unique `field_id`, locate it with a 1-based `page` number and a `rect` bounding box, and classify it by one of four `type` values: "text", "checkbox", "radio_group" or "choice". FORMS.md names the script that writes this list and shows how to call it:

```
python scripts/extract_form_field_info.py <input.pdf> <field_info.json>
```